**Decision guide: which `allowedMcpServers` list governs Claude Code?**

An admin who manages Claude Code from the Enterprise Admin Console, on computers that also carry managed settings, chooses where the list of permitted MCP servers lives. The outcomes below hold while a developer is signed in.

**Option A: leave the list on the computer.** The computer's `allowedMcpServers` applies as long as the console doesn't set it, which is also how `statusLine` and `claudeMd` behave. Turning off **Allow local MCP servers** doesn't stop the local servers on that list. They keep running whether or not `allowManagedMcpServersOnly` is set. Choose this when the computer's list already names the servers you want.

**Option B: define the list in the console.** Add `allowedMcpServers` to the console's JSON, or fill in **Allowed plugin MCP servers**. The computer's list gives way, and with **Allow local MCP servers** off, its local servers lose the exception that kept them running. The computer's allow rules for MCP tools, resources, and skills stop applying too. Choose this when the console should decide.

**Entries needed while Allow local MCP servers is off.** Two kinds of server need an entry, in the JSON's list if you have one and otherwise in the computer's list:

* A local server from a plugin that the managed settings turn on can't start without a `serverCommand` entry.
* A server in `managed-mcp.json` whose command or arguments contain `${VAR}` needs an entry in that same list.

**Version caveat.** Before Claude Code 2.1.337, the computer's `allowedMcpServers` stops applying at sign-in unless the computer also sets `allowManagedMcpServersOnly`.